A founder building scheduling software for dental offices plans to talk with receptionists next month. She has not written any questions yet and is unsure how to structure the conversations. A colleague mentioned the Design plugin's `/research-synthesis` command, so she looks there first.

That command serves a later stage. In Anthropic's anthropics/knowledge-work-plugins repository, the Design plugin's research-synthesis skill works on data that already exists, such as transcripts or survey results, and turns it into actionable insights. For research methods, interview guides and analysis frameworks, it points to a separate skill named user-research.

The founder should turn to user-research while she chooses a method and prepares her interview guide. Once the receptionist interviews are done and she has transcripts or notes, she can pass them to `/research-synthesis`.